A cloned repository may contain build scripts and test suites that run inside the agent's container, next to whatever code the agent produces. In Claude Managed Agents (beta), none of that code can read or exfiltrate the GitHub credential used for the repo, because the credential is never placed in the container at all. It is also absent from API responses. The value protected in this way is the `authorization_token` field of the `github_repository` session resource.